A bike-share operator sorts rider complaints with a small C# job. To force a tidy reply, the job ends every conversation with a half-written Claude turn reading `{"category":`. On the day the job switched to Claude Haiku 5.5, each call returned HTTP 400.

That technique is assistant prefill: a trailing `AssistantMessageParam` in the request's input, which the model is meant to continue. Claude Haiku 5.5 does not support it. Neither do Fable 5/5.1/5.2, Mythos 5/5.1/5.2, Opus 4.6+ or Sonnet 4.6+, and all of them answer such a request with a 400, so moving to one of those models won't help.

The replacement in the Anthropic C# SDK is structured outputs, set through `OutputConfig.Format` on the request. The developer removes the trailing `AssistantMessageParam` and specifies the required reply format in `OutputConfig.Format`.